A calendar-scheduling agent built on Claude got a low grade on one test case. Its owner sees only the number and wants to know what the agent did and why the judge model disliked it.

The `report.html` produced in the `/claude-api build-eval` workflow, which builds evals for Claude apps, gives access to that detail in one of two forms.

The full viewer has a Transcripts tab. Clicking into a case shows the full exchange (the system prompt, every tool call and result, and the model's response) alongside the grade and the judge's reasoning.

The lite report instead links each per-case row to its trace file, the saved record of that exchange. When reviewing pilot grading this way, the owner opens two or three of those files and reads the exchanges there. With the full viewer, the owner clicks into each case.